What can a company building on Claude do before it accepts the terms for offering zero data retention (ZDR), and what stays uncovered afterward? Both answers point to the same object. Beforehand, the company is free to create records for its end customers (its own customers) and attach their IDs to requests, since neither action depends on the terms. Afterward, ZDR can apply to an eligible end customer's requests, yet those records remain outside its scope. The records in question are user profiles.